Anthropic's guide "The AI investment firm" describes two ways that an investment firm's security staff use Claude and agents. Security teams work with Claude in red-team, blue-team, and purple-team exercises. Separately, agents enrich and triage alerts for the security operations team. The guide places both under the use case of working with Claude across the software lifecycle.